**Q: We applied through our vendor and the page reads "You're approved" with a "Set up organizations" button. So EFS is ready to switch on, right?**

Despite the wording, it isn't. In Anthropic's Verification Portal, **You're approved** with **Set up organizations** means that the terms for Enterprise Frontier Safeguards (EFS, in beta) aren't open to your company. For EFS, click **Contact support**.

The data retention exemption may still be available. Under it, Covered Models, the models that require data retention, run under your vendor's Legacy zero data retention (Legacy ZDR). Where Legacy ZDR applies, you can still get that exemption. It applies only if the vendor has Legacy ZDR and has completed its own steps with Anthropic.